**Briefing for engineers joining a Zoom Video SDK for Windows project**

These notes summarize guidance from video-sdk/windows, a skill in the partner-built Zoom plugin for Claude that lives in the anthropics/knowledge-work-plugins repository.

**Most common failure.** When callbacks do not fire, suspect the Windows message loop. By the skill's figure, a missing message loop causes 99% of "callbacks not firing" issues, and it ranks this as the most common issue. The SDK relies on the Windows message pump for callbacks, so without the loop they are queued and never delivered.

**Screen shares.** Knowing how to subscribe to a participant's video is not enough to view a remote share. The skill warns that share subscription works differently from video subscription and gives it its own example, `examples/screen-share-subscription.md`.

**Framework routes.** Three UI integrations are documented. Win32 native C++ apps use the SDK directly and render with the Canvas API, where the SDK draws the video itself. WinForms (.NET) apps pair a C++/CLI wrapper with Raw Data. WPF (.NET) apps pair a C++/CLI wrapper with BitmapSource.

**Wrapper guide.** Teams on either .NET route need the wrapper, and the skill supplies a guide of 8 C++/CLI patterns. The guide is general enough to wrap any native C++ library for .NET. Project setup and class layout come under Pattern 1, the basic wrapper structure. Native-to-managed callbacks come under Pattern 3, which relies on gcroot. Cleanup comes under Pattern 4, which combines a destructor and a finalizer for IDisposable. A list of common wrapper errors accompanies the patterns for troubleshooting.